A knowledge-management lawyer running an AI trial keeps hearing about problems long after they happened, when nobody remembers the details. Anthropic's adoption roadmap in "Claude for the legal industry" offers a tip for the pilot phase: schedule weekly check-ins with the pilot teams. The guide's reason is that they surface edge cases fast, and the people running a Claude pilot want to hear about those cases while they are fresh. It gives two examples of what can come up: citation hallucination and jurisdiction-specific variations. For her, the fix is a standing weekly meeting with each pilot team where the lawyers report what they ran into that week.